Sites.Selected is not supported by Claude's Microsoft 365 connector. As a result, the connector can't be scoped to an allowlist of specific SharePoint sites, and a project can't be pointed at one particular site. When a work or school account is connected, the connector searches across all SharePoint content that the user already has permission to access.